"Add domain" on the Domains page at admin.claude.com begins adding and routing an email domain in Claude centralized management, a beta for Enterprise plans. A parent organization owner or admin follows four steps:

1. Select "Add domain" and verify the domain.
2. Select the pencil icon in the SSO sign-in at column.
3. Select each identity provider the domain should sign in through, and clear any it should stop using.
4. Select "Save".

Sign-in changes as soon as the selection is saved.